**Writing retry logic around `axt-verify`. Which exit status is the retryable one, and when do I stop retrying?**

Retry on `3`, which means the check of the Access Transparency transparency log (beta) couldn't complete. With `run`, anything already verified is saved to the state file. The causes are:

- An event in `events FILE` whose index no published checkpoint covered within the wait.
- Network errors, rate limiting, or server errors that outlasted the retries.
- An unexpected response.
- A state file or `--save` file that couldn't be written.

Escalate a `3` that persists once you have had a successful run. For the uncovered-event case, if `events FILE` reports the same event as not yet covered on two runs at least a day apart, escalate it as a verification failure.